**Why an eval is audited before it is swept**

The "Picking the Right Model" workshop at the Code with Claude conference left its materials in the `rightmodel` folder of Anthropic's GitHub repository anthropics/cwc-workshops. The materials are not maintained and do not accept contributions. They include a Claude Code skill named eval-audit-and-sweep, which works in two phases: it audits an existing LLM evaluation suite (an eval), then sweeps that eval across models and inference parameters. Phase 1, the eval health audit, is described in `references/audit.md`.

The order matters because of how errors spread. The guide argues that a broken eval still yields numbers that look confident while pointing the wrong way, and that sweeping a broken eval multiplies the misdirection. It adds that, in practice, the most surprising results usually turn out to be bugs in the eval and not facts about the model. On that reasoning, an hour of auditing at the start routinely saves days spent chasing differences that are not real.

Four questions organize the checklist:

| Area | Question |
|---|---|
| Task design | Are the questions right? |
| Harness design | Is the scaffolding right? |
| Metrics hygiene | Are cost and latency being measured correctly? |
| Grader design | Is the scoring right? |

Each check is written as a direct instruction to Claude, which is told to examine the eval's actual code, config and data and not to stop at its README.

The checks are declarative, but the report to the human takes a different tone. Findings are framed as observations and suggestions, since the person who wrote the eval almost always has context that justifies choices an outsider would flag.